Halfway through preparing a release, a firmware engineer keeps Claude Code's pane of uncommitted changes open all afternoon. He wonders whether that pane could launch some other program or run a git command that alters his work.

The pane is the `diff` mod, a Claude Code plugin whose hooks are functions of the form `($, e, next)`, and its calls on `$` answer his question. It uses `$.process.run` for one program only, git, and only read-only. The git commands it runs include `git rev-parse`, `git diff --numstat`, `git ls-files` and `git status`.

For version control the mod makes two further calls, `$.vcs.detect` and `$.vcs.diff`. It asks `vcs.detect` at session start for the git root that its directory is under, and runs no git at that point.